Five cloud platforms can be reached with only three kinds of link to an Anthropic organization, because two of the links do double duty. Amazon Bedrock and Claude Platform on AWS share the AWS account link. The Anthropic managed and Google managed variants of Claude Models on Google Cloud share the Google Cloud project link. Claude in Microsoft Foundry stands alone under the Azure subscription link. Anthropic calls these linked cloud accounts, and they let programs that the organization is approved for apply in its cloud.